A link to check, sign and download a filled PDF is what a person receives after working through a government form with Claude and the Basic Docs plugin. Before that link arrives, the plugin's marketplace listing says, Claude locates the right form, uses the agency's own wording to explain every box, and enters the answers the person gives. Nothing is handed in by the plugin, and Basic Docs states that what it provides is not legal advice.